`playwright-best-practices-for-agents` is a skill in the Checkly plugin on the Claude marketplace. It provides what the listing calls "agent-first best practices" for writing, structuring, debugging and stabilizing Playwright tests in TypeScript/JavaScript. The practices are built around Playwright's agent CLI, a command-line interface whose name is `playwright-cli`.